Before sending in a rewritten code example, a freelance technical writer asks himself whether he is promising that it will work for everyone who copies it. The example is meant for the Anthropic SDK for Rust, so the answer lies in that project's Individual Contributor License Agreement v2.2 (`CLA.md` in anthropics/anthropic-sdk-rust).

Under section 6, Support and Warranties, contributors provide their Contributions, meaning the original work they intentionally submit to Anthropic, PBC for its products or their documentation, on an "AS IS" basis. They come without warranties or conditions of any kind, either express or implied. The disclaimer includes, without limitation, any warranties or conditions of title, non-infringement, merchantability, or fitness for a particular purpose.

Two exceptions limit it. The "AS IS" basis holds unless applicable law requires otherwise or something else has been agreed to in writing, so the writer should consider whether either applies to him.